# File uploads from Code sessions to the built-in browser

Claude Desktop on third-party (3P) includes a built-in browser that Claude uses to work with web pages in tasks and Code sessions. Starting with Claude Desktop 19.39161.0, Claude can also take a file from the device and upload it to a page in that browser during a local Code session. Organizations that manage the app from the Enterprise Admin Console should know that uploads might not be available to their users.

Whether the user is asked to approve an upload depends on three things: the session's permission mode, where the file sits, and where it is going.

**Permission mode.** Two modes, **Auto mode** and bypass permissions mode, let most uploads from the session's folders proceed with no approval from the user.

**File location.** Those same two modes treat a file from elsewhere on the device differently. An upload from outside the session's folders needs the user's approval, with one exception: the safety classifier reviewed the upload and allowed it.

**Destination.** A `localhost` page is a special case. Most uploads from the session's folders to `localhost` go ahead unprompted in every permission mode, so leaving Auto mode or bypass permissions mode doesn't bring back an approval question for them.

As an illustration, a developer testing an import form on a `localhost` page asks Claude to submit a sample file from the session's folder. In most cases the upload happens without a question, whichever mode is active. If the session is in Auto mode and the file lies outside the session's folders, the developer has to approve the upload unless the safety classifier has reviewed and allowed it.